Asset framing is a rule in the output contract of `k12-lesson-differentiation`, an agent skill in Anthropic's `anthropics/k12-teacher-skills` GitHub repository that adapts an existing lesson into below, at and above proficiency-level versions. The rule applies to below-tier documents, the student pages written for the below-proficiency group. It has two parts: student-facing language must not signal reduced expectations, and scaffolds (supports such as organizers, annotation frames and sentence supports) appear as natural task design, not as announced supports.